The `tools` field separates a read-only subagent from one that executes commands in the Claude Agent SDK, where a subagent is a separate agent instance spawned by the main agent. Setting it to `["Read", "Grep", "Glob"]` yields a read-only agent such as a code reviewer. Setting it to `["Bash", "Read", "Grep"]` adds Bash access, which lets a test runner run test commands. Both appear in this Python dict:

```python
from claude_agent_sdk import AgentDefinition

agents = {
    "code-reviewer": AgentDefinition(
        description="Expert code review specialist.",
        prompt="You are a code review specialist.",
        tools=["Read", "Grep", "Glob"],
    ),
    "test-runner": AgentDefinition(
        description="Runs and analyzes test suites.",
        prompt="You are a test execution specialist.",
        tools=["Bash", "Read", "Grep"],
    ),
}
```